**I don't send `system` anymore, so are its cache slots free?**

*After turn one of my Claude message thread, requests omit `system` and `tools`. I take it their `cache_control` markers stop counting against the limit?*

They still count. On message threads (Claude API, beta), breakpoints on the `system` and `tools` of the create request keep working on all later turns, and they count again toward the limit of 4 on every continue request. Breakpoints on earlier stored messages do not count.

Suppose the create request had two breakpoints on `system` and one on `tools`, and you send a top-level `cache_control`, which counts as one. Every continue request is already at 4. Marking one more block in the new messages returns a 400 error with the code `thread_unsupported_request`.